# Idle time and parallelism: the two limits on an `ant` worker

In Claude Managed Agents (beta), a self-hosted worker is a process on your own machine that serves sessions for a `self_hosted` environment. The `ant` CLI offers it in two forms. `ant beta:worker poll` claims work items from the environment's queue, and `ant beta:worker run` handles a single claimed session and then exits. Two limits shape how a worker treats a session.

## The limit on waiting

`--max-idle` sets how long the worker waits while a session is idle, and it defaults to `60s`. The outcome at expiry depends on the command. `run` exits, while `poll` stays alive and proceeds to the next work item. One kind of idleness is excluded: while the session is idle with a `requires_action` stop reason, the time does not count.

## The limit on simultaneous calls

`--max-concurrent-calls` sets how many of a session's tool calls may run at the same time. Its default is `1`, so three pending calls execute one after another. A larger number allows them to run concurrently, under the same rules that apply in the SDK.

## Switching each limit off

The two flags use different values for "no limit", and they are easy to confuse:

| Flag | Default | Value that disables it |
| --- | --- | --- |
| `--max-idle` | `60s` | `0` |
| `--max-concurrent-calls` | `1` | `-1` |

This in-process worker waits two minutes and permits up to four calls at once:

```bash
ant beta:worker poll --max-idle 120s --max-concurrent-calls 4
```

This one has neither limit:

```bash
ant beta:worker poll --max-idle 0 --max-concurrent-calls -1
```

Both examples assume that no `--on-work` script is present. With such a script, `poll` ignores these flags, and they belong on the `run` command that the script starts.